**Starting or messaging a Claude Code cloud session from the terminal**

Both creating a cloud session and queuing a message into one that already exists are handled by a single Claude Code CLI flag. To reach an existing session, supply its claude.ai/code URL or its ID (`session_...` or `cse_...`) and include `-p`; the message is then queued there. To begin a new session, supply a description of the task. The flag is `--cloud`, and `claude --cloud "Fix the login bug"` shows the new-session form.